**Getting borrower filings and peer spreads into Claude**

Before reviewing a loan renewal, a credit analyst can have Claude retrieve the borrower's filings, three years of financials and peer spreads, then read them alongside the underwriting workbook. The retrieval depends on one setup step: enabling the entry that Claude lists as "S&P - Deterministic Retrieval". That entry is the S&P Global connector, and Claude uses it for borrower data during the opening ratio analysis and policy check of a credit memo workflow.